A tech lead keeps seeing the same pattern when her team submits agent code for review: it was written against how the API used to work, and the mismatch surfaces late. She asks whether this is peculiar to her team.

CodeRabbit's experience suggests that it is common. The company said it reviews millions of PRs (pull requests) a week and sees how often stale API knowledge causes production issues. CodeRabbit bundles the claude-api skill, which supplies Claude with knowledge for writing Claude API code, and it described the effect this way: "The Claude API skill keeps Claude current as our SDKs change, so developers building agents run into fewer review-time surprises." That benefit is CodeRabbit's own claim about the skill.